No action was required from organizations when Anthropic raised Claude API rate limits and reduced the usage tiers to Start, Build, and Scale on June 26, 2026. An organization that wants to know which tier it is on, or what its current limits are, can look up both in the Claude Console.